Suppose a support triage agent in Claude Managed Agents follows instructions concealed inside a ticket, and one of its sessions is rated high risk. The administrator needs to learn what the agent did and prevent a repeat. The work runs in a fixed order: bring up the findings, read what was found, put the fix in place, then deal with the sessions that already exist. These four steps make up the investigation of an agent flagged by risk detection.